**Agentic Messaging Primitives (MCP roadmap)**

Agentic Messaging Primitives is the first priority area of the Model Context Protocol (MCP) roadmap as updated on 2026-11-16. Its responsible Core Maintainers are Caitie McCaffrey, Clare Liguori and Peter Alexander. The area covers the messaging patterns that agentic workloads need beyond request and response: work that runs for minutes, servers that push, results that stream, and a way to steer work mid-flight. Its contents reflect current thinking and may change.